**Q: I left a Claude Code conversation in VS Code in the middle of planning. When I resume it, am I still in plan mode, or do I always have to set it again?**

You don't always have to. Plan mode is one of Claude Code's permission modes, and Claude Code v2.1.246 or later restores it when the conversation you resume ended in plan mode.

The VS Code extension has exceptions. In some setups, such as when `claudeCode.claudeProcessWrapper` is configured or the starting mode comes from `claudeCode.initialPermissionMode`, plan mode returns only if you switched to it in extension version 2.1.335 or later.

Check the mode after resuming. If plan mode is off and you want to keep planning, switch the permission mode to **Plan** before sending your next message.